**After I dropped one tool and recreated my Claude message thread, do the earlier thinking blocks still carry the reasoning forward?**

Not on a model with preserved thinking. A message thread (a Claude API beta, header `message-threads-2026-08-12`) holds `system` and `tools` from its create request, so changing either one means a new create request with the full conversation. On such a model, that change invalidates the `thinking` and `redacted_thinking` blocks already in your history. If you send them anyway, the API can answer with a "bound to a different conversation" 400 error.

Filter both block types out of the new create request. Keep them out of any later replay too, meaning a resend of the full conversation after the thread can't be continued. The cost is that the model replies without that earlier reasoning.